**Ctrl-C on `ant beta:worker poll`: does it drop the work it's in the middle of?**

It doesn't. `ant beta:worker poll`, the `ant` CLI's worker for self-hosted Claude Managed Agents environments, handles SIGINT (what Ctrl-C sends) and SIGTERM the same way: it drains its in-flight work and then exits cleanly. You write no signal handling for that. The SDK workers differ, since there you wire the signals up yourself. In Python you cancel the task running `EnvironmentWorker.run()`, and in TypeScript you abort an `AbortController` whose signal the worker holds. Because the CLI drains before exiting, let the process finish on its own after you signal it.